**Reading the details of a failed Claude Sonnet 5.5 call**

To see why a request was refused, whether for a prompt that is too long or an unsupported `thinking` setting, print the exception that the Anthropic Python SDK raises. For an oversized prompt to Claude Sonnet 5.5, the printed text held the 400 code, the error's `type` and `message`, and a `request_id`:

```
Error code: 400 - {'type': 'error', 'error': {'type': 'invalid_request_error', 'message': 'prompt is too long: 1800065 tokens > 1000000 maximum'}, 'request_id': 'req_011Cfdh4XWok6x352LDwYdg6'}
```

Capturing this output takes a `try` block with `except Exception as e` wrapped around `client.messages.create(...)`.